`agent.id` and `agent.version` are the two values to store after creating an agent in Claude Managed Agents (beta). The ID is reused by every later session, each session being one run of the agent. The version, combined with the ID, builds the reference that pins a session to one exact version of the config. In the TypeScript SDK, with other fields omitted:

```typescript
const session = await client.beta.sessions.create({
  agent: { type: "agent", id: agent.id, version: agent.version },
});
```